A credit union is adding car insurance quotes to its member chat. Its rating function needs five values every time, three of them whole numbers, and the developer's stopgap is a paragraph of regular expressions that digs them out of the conversation.

A tool definition on the Claude API declares such inputs in `input_schema`, which describes the arguments Claude supplies when it requests the tool. The `get_quote` tool in Anthropic's Python support chatbot for `claude-opus-5-6` uses an object with five described properties:

```python
"input_schema": {
    "type": "object",
    "properties": {
        "make": {"type": "string", "description": "The make of the vehicle."},
        "model": {"type": "string", "description": "The model of the vehicle."},
        "year": {"type": "integer", "description": "The year the vehicle was manufactured."},
        "mileage": {"type": "integer", "description": "The mileage on the vehicle."},
        "driver_age": {"type": "integer", "description": "The age of the primary driver."},
    },
    "required": ["make", "model", "year", "mileage", "driver_age"],
},
```

Only `make` and `model` are strings. `year`, `mileage` and `driver_age` are integers, and all five appear in `required`, so none is optional.